**Reading `slash_commands` in TypeScript and Python (Claude Agent SDK)**

`slash_commands` holds the commands available in a Claude Agent SDK session, and you read it from the init message inside the `query()` loop. TypeScript exposes it directly on the message once `type` is `"system"` and `subtype` is `"init"`. Python differs: test for `SystemMessage`, imported from `claude_agent_sdk`, and read `message.data["slash_commands"]`.

```typescript
import { query } from "@anthropic-ai/claude-agent-sdk";

for await (const message of query({
  prompt: "Hello Claude",
  options: { maxTurns: 1 }
})) {
  if (message.type === "system" && message.subtype === "init") {
    console.log(message.slash_commands);
  }
}
```